**Keeping an imported project whole when its name matches yours**

Merging an imported project into a same-name project that you made on the new computer has costs in Claude Desktop for Claude for Government. Chats and memory move into your project, but the files stay in a folder outside it, and the imported instructions are discarded when your project already has instructions. That is what **Merge into existing** does here. To lose nothing from the imported project, click **Keep separate**. Both buttons are in the **Duplicates** step, shown once the export zip file's import is done.